**Worked example: reading a workspace's inference data privacy settings with Terraform**

An engineer wants to see where a workspace's retained inference data and transcript copies go, and whether Anthropic's human review applies. The Anthropic Terraform provider (`anthropics/anthropic`, in public beta) reports this through `inference_data_privacy`, an attribute of the `anthropic_beta_workspace` data source. That data source shows the same workspace that `anthropic_workspace` manages, with the arguments that are still in beta.

The first attempt supplies only `workspace_id`, the single required argument. Terraform does not read `inference_data_privacy` in that case, because it reads the attribute only if `efs-2026-10-01` is put in `betas`. The optional `betas` argument is a list of strings sent in the `anthropic-beta` header on top of the provider's `betas`, so the engineer adds the value:

```hcl
data "anthropic_beta_workspace" "example" {
  workspace_id = var.workspace_id
  betas        = ["efs-2026-10-01"]
}
```

Now the attribute is read. Suppose the organization doesn't have External Storage enabled. The nested `safeguards_storage` attribute, which says where the data that Anthropic's safeguards systems retain for the Workspace goes, is included even so. The other nested attributes, `human_review` and `transcripts_storage`, each have a value only if the corresponding feature is enabled.

The same lookup also shows whether the workspace is archived. The `archived_at` attribute is `null` for a Workspace that is not archived, and otherwise it is an RFC 3339 datetime string, the same format as `created_at`. The `display_color` attribute gives the hex color code that represents the Workspace in the Anthropic Console.